A water-chemistry helper for an aquarium supply shop has to read uploaded test results and suggest a dosing schedule. Reviewing its setup, the developer realizes that it holds tools the job never calls for, and that nobody has decided which actions deserve a sign-off.

Claude Managed Agents (beta) offers two tool-level settings, and they answer different questions. The first is which tools the agent has at all. Set `default_config.enabled` to `false` on the agent toolset, then enable only the tools that the helper needs. The second is how risky actions get approved. That is `permission_policy`, set on each tool.

For the policy, `auto` is recommended on most tools. Choose `always_ask` when a tool's changes outside the sandbox can't be undone, or when relayed end-user text alone should not make it run. Java and PHP spell the fields `defaultConfig.enabled` and `permissionPolicy`.